**Checking adoption and session metrics for Claude Science**

To see how far members have adopted Claude Science and what their session numbers look like, an administrator needs Analytics, which can be opened by two routes. One is the user menu. The other is going to Organization settings > Claude Science and following the Monitor usage link. Once Analytics is open, these metrics are on the tab named Claude Science.